# The Zoom Video SDK Skill for macOS

Anthropic's knowledge-work-plugins repository on GitHub contains a partner-built Zoom plugin, a Claude plugin for planning, building, and debugging Zoom integrations. One of its skills is `zoom-video-sdk-macos`, defined in the file `partner-built/zoom-plugin/skills/video-sdk/macos/SKILL.md`. Its subject is the Zoom Video SDK for native desktop apps on macOS.

The skill file opens with a block of metadata that gives the skill's name, its purpose, and the phrases associated with it:

```yaml
---
name: zoom-video-sdk-macos
description: |
  Zoom Video SDK for macOS native desktop apps. Use when building custom macOS video sessions
  with native UI control, tokenized join, and desktop-oriented media/device workflows.
user-invocable: false
triggers:
  - "video sdk macos"
  - "zoom video mac"
  - "macos custom video"
  - "mac desktop video sdk"
  - "video sdk cocoa"
---
```

According to the `description` field, the skill applies to custom macOS video sessions, and three traits characterize that work: native UI control, tokenized join, and media and device workflows oriented toward the desktop.

Two further fields follow the description. The `user-invocable` field is set to `false`, which marks the skill as one that is not invoked by the user. The `triggers` field holds five phrases. Four of them name the platform as "macos" or "mac", and the last one, "video sdk cocoa", uses the word "cocoa" instead.

Below the metadata, the body of the file repeats the scope in a single line: "Use this skill when building custom macOS desktop video session apps." Most of what remains is links to supporting files. Under the heading "Operations" there is one entry, `RUNBOOK.md`, which the skill describes as a "5-minute preflight and debugging checklist."